# Merge limits during a Claude Code watch, and where they stop

After `/ship` reviews a pull request, or after you type `/steward`, Claude keeps working on that pull request from your Claude Code session. This watch is meant to leave the merge to you, and Claude Code supports that with limits that apply whenever Claude acts without a message from you.

On those turns, Claude's direct `gh` and `git` commands can't merge the pull request, approve it, turn on auto-merge, or force-push. The `gh` and `git` commands that remain are limited to a short list, and tools that the watch doesn't need, such as connectors, `WebFetch` and `WebSearch`, are refused. Typing `/ship terms` during the watch displays the limits.

These limits don't guarantee that nothing merges. The watch uses your code host sign-ins, so it could still merge a pull request that the branch rules let you merge without another person's approval. Four routes matter:

1. **Session settings.** A permission rule or a hook can let commands past the limits.
2. **Your own messages.** In a terminal session, the limits are off while Claude answers a message that you typed when it was idle, and while it handles a background task's result that arrives during that time. In auto mode, Claude may then be allowed to merge.
3. **Programs on your branch.** Claude runs them, your tests for example. Claude Code checks only the command that starts a program, under the session's permission mode, so the program can merge or force-push with your credentials.
4. **The host.** With auto-merge or auto-complete on, the host merges once checks and reviews allow. Something that Claude does, such as resolving a thread, can bring that about. Turn the setting off to prevent it.